**Margins, spacing, header and footer for a branded PDF**

One-inch margins, 1.15 line spacing and 12pt after each paragraph set the body of the page. Across the top, reading left to right, run the logo, document title and page number; across the bottom run the copyright notice, date and classification. Anthropic's claude-cookbooks repository gives this PDF specification in its example custom skill `applying-brand-guidelines`, built around the fictional Acme Corporation brand.